Permission to read the live ticketing system is still weeks away, and a facilities team lead doesn't want her developers idle while they wait. She has an archive of closed maintenance requests and wonders whether it will do for testing their agent.

The playbook of Anthropic's forward deployed engineering (FDE) team, published in December 2026, allows this fallback. If read access to live data is not available early, a team can start its evals from historical cases, with subject matter experts (SMEs) annotating the reasoning behind each outcome. This gets the build moving. The playbook warns of a cost, though: it usually creates more work in production shadow mode, the stage where the agent runs on live cases without its outputs being acted on. Historical records lean toward the common paths and rarely include the reasoning, which is why the SME annotations matter.